Claude Ship is an Anthropic product whose components act on a pull request (PR) until it is ready to merge. Code Review finds issues on the PR. PR Steward pushes fixes. Claude Approvals approves under the team's policy. Both PR Steward and Claude Approvals were labeled beta in "The path to an AI-native SDLC", the article of December 17, 2026 that shows this flow.